Nadia maintains the backend of a small online bookshop and spends most of her working day in a terminal. Her team uses Sentry, and she would like Claude to have guidance on working with it through typed commands. She wonders whether anything ready-made exists for that.

The Claude plugin marketplace lists a plugin called Sentry CLI. Its listing describes it as "Skills for using the Sentry CLI to interact with Sentry from the command line". CLI is short for command-line interface, meaning a tool operated by typing commands, which matches the way Nadia works. A plugin is an add-on for Claude, and what this one supplies is skill content about using that tool. To get it, she opens the listing at claude.com/marketplace/plugins/sentry-cli and selects "Add to Claude".